A game-master application might supply the player's current score afresh with each move. If that line sits ahead of a cache breakpoint in the Claude API prompt, every new value invalidates the breakpoint, since prompt caching matches exact prefix bytes. Placing the line at the end, past the final `cache_control` marker, avoids the problem. That is the assigned position for any input classified as changing per turn.